Overlapping roles in claude.ai never reduce what a member can do on the Security posture page, because the broadest matching source applies. An **Owner**, **Primary owner**, or holder of a custom role with **Owner access** keeps full control. Below that, a member who may see the page, attest, and clear attestations but not switch the page off or on has **Can manage**. A member limited to seeing the page has **Can view**, which applies only when neither higher source fits.